Device setting names reported by Claude Desktop began to be counted in release 2026.12.09.1, while the values of those settings were left out of the count. Each member's app version, operating system, and installer type were also recorded from then on and tallied per organization. The recording and counting were done by the Claude for Government service.